**Q: As a Claude Enterprise owner, can I see which plugins and skills exist in my org, including ones people made themselves? Can I read their files?**

You can see the list, but not the files of user-created items. On Team and Enterprise plans, the "Inventory" tab in Organization settings > Plugins & skills lists every skill and plugin your organization governs, including those that users created for themselves. Each row shows the item's source, version, capabilities, audience, and how many people used it in the last 30 days.

For a skill or plugin that a user created, the Inventory tab shows metadata and sharing status only. The files themselves are not displayed.